When a program needs the membership record of a single person in a particular Workspace, the Claude API offers a direct lookup. Sending a GET request to `/v1/organizations/workspaces/{workspace_id}/members/{user_id}`, with the two placeholders replaced by real IDs, retrieves that one member. This operation is called Get Workspace Member, and the API reference places it in the beta organization group.